Moving a platform's customer from zero data retention (ZDR) to Enterprise Frontier Safeguards (EFS) involves two waits. The first is for the Anthropic account team to confirm that the platform can mark this customer for EFS. The platform holds off until the answer arrives, because the steps that follow end the customer's ZDR. The second wait comes after the customer is marked again: Anthropic has to approve the customer's user profile before the platform moves their requests to a workspace with EFS on.